A volunteer coordinator at a food bank asks her developer friend, Sam, to automate the roster of their Zoom chat channel. Sometimes individuals come and go, and sometimes an entire group does.

The Chat Channels tag of the Zoom Team Chat API covers both, according to the Zoom plugin's Team Chat reference in anthropics/knowledge-work-plugins:

```
/chat/channels/{channelId}/members
/chat/channels/{channelId}/members/{identifier}
/chat/channels/{channelId}/members/groups
/chat/channels/{channelId}/members/groups/{groupId}
```

On the first path, GET lists members (`listUserLevelChannelMembers`), POST invites them (`InviteUserLevelChannelMembers`) and DELETE batch removes them (`batchRemoveChannelMembers`). DELETE on the second path removes one member (`removeAUserLevelChannelMember`). For groups, the third path lists with GET (`listChannelMembersGroups`) and invites with POST (`inviteChannelMembersGroups`), while DELETE on the fourth path removes a member group (`removeAMemberGroup`). Sam should note the capital I in `InviteUserLevelChannelMembers` when searching by operation ID.